**Migration checklist: moving one Java call from `client.messages()` to `client.beta().messages()`**

Suppose an existing class calls the Claude API through `client.messages()` and must now use the MCP connector, a feature that the Java SDK offers on the beta endpoint. The call changes path, and the imports change with it.

1. **List the current types.** On the non-beta path, the class takes its request and response types from `com.anthropic.models.messages`. That package is the home of `MessageCreateParams`, `Model`, `Message`, `StopReason` and the `StructuredMessage*` classes.

2. **Change the call.** Replace `client.messages()` with `client.beta().messages()`. The first path uses `com.anthropic.models.messages.*`, while the second uses `com.anthropic.models.beta.messages.*`.

3. **Replace the `MessageCreateParams` import.** Each of the two packages has its own class under this name. The name in the method body stays the same, which makes this step easy to skip.

```java
// before, for client.messages()
import com.anthropic.models.messages.MessageCreateParams;

// after, for client.beta().messages()
import com.anthropic.models.beta.messages.MessageCreateParams;
```

4. **Bring in the beta-endpoint types.** `BetaMessage` and `BetaStopReason` are in `com.anthropic.models.beta.messages`. So are the two MCP types, `BetaMcpToolset` and `BetaRequestMcpServerUrlDefinition`. The package also contains `BetaContextManagementConfig` and the `BetaTool*` classes.

```java
import com.anthropic.models.beta.messages.BetaMcpToolset;
import com.anthropic.models.beta.messages.BetaMessage;
import com.anthropic.models.beta.messages.BetaRequestMcpServerUrlDefinition;
import com.anthropic.models.beta.messages.BetaStopReason;
```

5. **Check the calls that did not move.** Any code that still uses `client.messages()` keeps the non-beta `MessageCreateParams`. A class that calls both paths needs both classes, and Java allows only one of them to be imported by simple name, so the other is written with its fully qualified name.